**Q: We've got existing material we want to bring into Zoom Docs instead of starting from a fresh file. Is there an API for that, and can I tell how it's going?**

The Zoom Docs API has an Import group with two operations, per the endpoint reference in the Zoom plugin from Anthropic's knowledge-work-plugins repository. A POST to `/docs/imports` creates a new file by import, and the operation is called `Createanewfilebyimport`. The import's status comes from a GET on `/docs/imports/{importId}/status`, named `Getdocsfileimportstatus`.

```
POST /docs/imports                     Createanewfilebyimport
GET  /docs/imports/{importId}/status   Getdocsfileimportstatus
```

Importing has its own path, separate from POST `/docs/files` (`CreateDoc`), which is the File Management operation for creating a new file.